**`completionExecutor` and `streamHandlerExecutor` should not share a bounded executor**

`completionExecutor` and `streamHandlerExecutor` set two executors on an Anthropic Java SDK client. The first starts async Claude API requests, processes responses and runs chained callbacks; the second runs handlers for async streams. Don't pass the same bounded executor, meaning one with a limited number of threads, to both. Each async stream holds a `streamHandlerExecutor` thread until it ends, so a few streams could take every thread and delay all other async calls.